# Troubleshooting Linked billing: requests fail with `user_profile_billing_not_authorized`

**Applies to:** apps that use Linked billing (Claude Platform OAuth, beta, Claude API) to bill requests to a customer's Claude organization.

**Symptom.** Requests billed to one customer worked earlier and are now refused with `user_profile_billing_not_authorized`. Some calls may return `401 authentication_error`.

**What it points to.** The connection, meaning the approved link between your app and the customer's organization, has probably ended. When your app still exists and no newer connection has taken the old one's place, refusals typically begin within about 10 seconds. The `401` can appear instead when a request carries the access token of the ended connection.

**Confirm it.** Open your User profiles page. A customer whose connection ended without replacement shows as **Unlinked**.

**Find the cause.** The customer may have unlinked your app, which produces no webhook event or email for you. It may also be something on your side that sent the customer no email:

- An Admin in your organization unlinked the customer in the Console.
- Your back end presented a refresh token again more than 30 seconds after first using it.
- The test user who approved the connection was taken off your app's **Test users** list.

Deleting the app is also silent and ends all connections together, but the refusal behavior above describes an app that still exists.

**Fix it.** Link the customer again. The existing profile can be reused, so a new one isn't needed. If refresh token reuse was the cause, correct that code path first, or the same mistake will end the next connection as well.